Aiko leads engineering at a game studio and has been tracking, in a hand-edited spreadsheet, which role each build bot holds in each workspace. The sheet has drifted out of date, and she no longer trusts the row for one bot.

She can ask the Claude API directly. Calling Get Service Account Workspace Member at `GET /v1/organizations/workspaces/{workspace_id}/service_accounts/{service_account_id}` returns a `ServiceAccountWorkspaceMember` object, which is the membership record for that service account in that workspace. Its `workspace_role` field holds the role the account has in the workspace named in the request, for example `"workspace_admin"`. Reading that field answers her question for the bot she doubts.

To make the call, Aiko needs an OAuth access token with the `org:admin` scope; an Admin API key is not accepted. An archived workspace returns 400, and an archived service account returns 404.